**Approvals that still count with no reuse configured**

An author pushes a change and then reverts it, so the pull request's diff is back to the version a reviewer approved. Claude Approvals can count that approval, and the same goes for a Code Review pass or a `repo/` or `org/` classifier's answer given on that version. Earlier approvals and answers can also remain valid when a push touches nothing but files that no rule matches. Neither case needs the `reuse` key: both can occur when the policy file omits it or sets it to `false`, and they aren't the only such cases.